Conducting research, improving Anthropic's models and services, and publishing results are the purposes for which Anthropic uses the answers people gave in survey sessions finished in December 2025. Anthropic follows the same approach for these answers that it follows for Feedback data. The sessions in question belong to Anthropic Interviewer, the research survey tool that runs on the Claude Free, Pro and Max plans. A participant from that month can expect their responses to contribute to model improvement as well as to published findings.